# Memo: why the Claude Haiku 5.5 cost forecast has to be rebuilt

**To:** the owner of the API budget
**Subject:** moving our Messages API traffic from Claude Haiku 4.5 to Claude Haiku 5.5

Our current forecast multiplies Claude Haiku 4.5 token counts by Claude Haiku 4.5 prices. Neither input carries over, for three separate reasons.

**Text.** A tokenizer splits text into the tokens that the API counts. Claude Haiku 5.5 shares its tokenizer with Claude 4.7 and later models, and identical text comes out at approximately 30 percent more tokens than on Claude Haiku 4.5. A prompt of 10,000 tokens would land near 13,000, but the true increase depends on the content.

**Images.** Claude Haiku 4.5 and earlier Haiku models are on the standard image tier, which shrinks anything above 1,568 pixels on the long edge or 1,568 visual tokens. Claude Haiku 5.5 is on the high-resolution tier, where downscaling begins only above 2,576 pixels or 4,784 visual tokens. For a 2,000 by 1,500 pixel photo, that means about 2.5 times as many visual tokens.

**Long conversations.** Thinking blocks hold the model's reasoning. Claude Haiku 4.5 retains only those from the latest turn, while Claude Haiku 5.5 keeps the earlier ones in context too, and they add input tokens. Thinking block clearing removes the older blocks.

**Requested action.** Because the text increase varies, we should measure it instead of applying a flat multiplier. Engineering will run token counting on our real prompts with `model` set to `claude-haiku-5-5`, and the old counts will be discarded. The forecast then uses those new counts with Claude Haiku 5.5 prices, including its higher prices for long prompts.